**Cloud sessions in Claude Code 2.1.314: setup scripts and scheduled tasks**

Cloud sessions started from the web, desktop and mobile apps were changed in Claude Code 2.1.314 to start even when a setup script exits with an error. Previously they failed to start in that case. Scheduled tasks improved in the same version: runs in Anthropic's cloud now load the plugins enabled on the user's claude.ai account.